**Briefing: Pinterest Ads by Markifact**

Pinterest Ads by Markifact is a plugin listed in the Claude marketplace. Its stated purpose is to let users create, manage and report on Pinterest Ads in Claude. The listing credits this work to a component that it calls Markifact's Pinterest Ads MCP.

**Creating.** According to the listing, the Pinterest Ads MCP builds campaigns, ad groups and ads. Three ad formats are named: image ads, video ads and carousel ads.

**Managing.** Four things fall under management in the listing's description. The Pinterest Ads MCP is said to manage budgets, keywords, audiences and promotions.

**Reporting.** The third activity is the shortest in the description: the listing says that the Pinterest Ads MCP pulls reports.

**The approval condition.** One sentence in the listing governs everything that alters a user's Pinterest Ads: "Every change waits for your approval." The word "every" covers the creating work and the managing work alike. A new carousel ad is a change, and so is a revised budget or an edited set of keywords, so by the listing's account each of them is held until the user approves it.

All of these capabilities, and the approval condition, are the claims of the plugin's marketplace listing.